Restarting the server wipes every chat in Anthropic's minimal chat demo for the Claude Agent SDK. The cause is that chats are held only in memory, by `chat-store.ts` in the `server/` directory, with no database behind them. The README lists persistent storage as something to consider for production use. This limitation applies to Simple Chat App, the `simple-chatapp` project in the GitHub repository anthropics/claude-agent-sdk-demos.